**If a desktop app I installed from a Claude artifact calls Claude, does that come out of my plan's usage?**

It does. Requests that an app made with Claude's "Install as app" feature sends to Claude count toward your plan's usage limits. Every such app can use Claude as well as your connectors. The app also updates automatically whenever the artifact it was installed from is edited. According to Anthropic, this makes building and maintaining apps simpler for knowledge workers and developers alike. The feature began rolling out in beta in Claude for Mac and Windows on November 24, 2026.